**The `compaction` parameter with async tools**

The `compaction` parameter requests compaction on demand on the Claude Messages API, and it isn't available with async tools. If `messages` holds a running result (a `tool_result` with `status: "running"`) or a late result (a further result for that call, sent afterward), a request that sets `compaction` returns a 400 error. The error persists even after every call has ended. Compaction at a token threshold, through the `compact_20260112` edit, is a different feature and is supported.